**The `product` dimension in plugin analytics**

On `GET /v1/organizations/analytics/plugins`, the Claude API's beta Get Plugin Usage endpoint, `product` has exactly three possible values: `chat_cowork_unified`, `claude_code` and `cowork`. These are the only surfaces with plugin attribution. The first value stands for Chat and Cowork unified, meaning Cowork's features inside claude.ai chat, and a filter accepts it only where Chat and Cowork unified is available.

```
filter[]=product:claude_code
```